`CLAUDE_CODE_AUTO_MODE_SERVER` is an environment variable that affects which classifier Claude Code's auto mode uses on Bedrock, Vertex and Foundry. Version 2.1.273 changed auto mode on those three platforms to use the local classifier by default, a default that the changelog described as holding "for now". Setting the variable to `1` selects the platform's server-side classifier instead:

```bash
CLAUDE_CODE_AUTO_MODE_SERVER=1
```